**`unzip -l` for checking a packaged Claude skill**

The `unzip -l` command lists what an archive contains, which shows how a packaged custom skill for Claude is laid out:

```bash
unzip -l my-skill.zip
```

Look for the entry for `SKILL.md`, the skill's instruction file. It should carry the directory prefix, as in `my-skill/SKILL.md`. A bare `SKILL.md` with no `my-skill/` in front means the folder's contents were zipped instead of the folder. Fix that by zipping again from the parent folder, which puts the skill directory at the top level.